**Keeping your folders from being offered to other devices**

Claude Desktop can offer folders on your computer to your phone and other devices so that they can start new Claude Code sessions. To stop that, open **Settings > Code** or **Settings > Claude Code** in the Desktop app and find the **Use Remote Control from your phone and other devices** dropdown. Two of its four choices offer folders, and two don't. Select either of the two that don't: **Only continue existing sessions** or **Off**.